**Briefing: ground rules and multiplicity in protocol Section 9.4**

*Subject.* Step 4 of the clinical-trial-protocol skill in Anthropic's anthropics/healthcare repository directs Claude to generate Section 9.4, Statistical Analyses. The target is about 400 lines, and all subsections from 9.4.1 to 9.4.9 must be present with detailed methods.

*Descriptive and inferential defaults (9.4.1).* Categorical variables appear as n (%). Continuous variables appear as mean ± SD, median, range or interquartile range (IQR), min and max. Alpha is 0.05, two-sided unless specified, and treatment effects carry 95% confidence intervals (CIs).

*Covariates and assumptions.* Age, sex, the baseline primary endpoint value and stratification factors are among the pre-specified covariates. Shapiro-Wilk and Q-Q plots assess normality, Levene's test assesses homogeneity of variance, and Schoenfeld residuals assess proportional hazards. A violated assumption leads to a transformation or a nonparametric test.

*Multiplicity for primary endpoints.* Multiplicity is the issue raised by running several hypothesis tests. The general approach makes no adjustment for the primary endpoint. When a protocol has multiple primary endpoints, it must specify an adjustment method or a hierarchical testing order.

*Secondary endpoints (9.4.3).* The skill covers 2 to 5 secondary endpoints, each analyzed in the Intent-to-Treat population of all randomized participants. The method is analysis of covariance (ANCOVA), logistic regression or Cox regression, and the result is a mean difference, odds ratio or hazard ratio with 95% CI and p-value. The protocol picks one multiplicity strategy: hierarchical testing in a specified order, no adjustment with the analyses treated as exploratory, or Bonferroni/Holm adjustment.

*Sensitivity analyses.* The primary efficacy endpoint is also examined through per-protocol, complete case, alternative missing data method and unadjusted analyses.